The `zoom-meeting-sdk-electron` skill, found in the partner-built Zoom plugin in Anthropic's knowledge-work-plugins repository, gives a two-part rule for authenticating an Electron app that uses the Zoom Meeting SDK: "Keep SDK key/secret server-side; generate SDK JWT on backend." The SDK JWT is the token used in the SDK's auth step. Its generation and the auth callbacks are covered in the skill's Authentication Pattern example, `examples/authentication-pattern.md`.